**Which stops let an async tools script keep calling tools in Claude Managed Agents? I'd guessed a billing problem or a limit error would block every call.**

On the primary thread (beta), new calls can still run after these stops:

- `billing_error`
- The tool use limit, `tool_use_limit_reached_error`
- The compaction limit, `compaction_limit_reached_error`
- Another `exhausted` error from a model request, meaning a `session.error` event whose `retry_status` has the type `exhausted`

In each case your next message leaves the scripts open, and the agent can read it before they end.

Billing has one caveat: after a `billing_error`, the `auto` permission policy can deny a call because of that error.